The `instructions` string on a Claude Managed Agents `memory_store` resource accepts up to 4,096 characters and may be omitted. It supplements the `name` and `description` of the memory store (public beta, text documents that persist across sessions) with guidance for one session. The platform injects a short description of each mount into the system prompt automatically, covering its name, path, access level and `instructions`. Developers therefore have no need to tell the agent that the store is attached. A Python example value:

```python
"instructions": "User preferences and project context. Check before starting any task."
```